Besides taking action in a workspace, the Modal connector for Claude lets Claude look at what is there. Claude can list the user's Modal apps and check on function calls and Sandboxes that are currently running. The connector also lets Claude search the Modal docs while it works, so it can look up Modal's documentation in the middle of a task.